**Surely the worst outcome of editing a `tools[]` entry mid-conversation is a prompt cache miss?**

The cache restart is only half of it. Changing a tool's entry in `tools[]` also invalidates the thinking blocks that Claude produced earlier in the conversation. Sending those blocks back returns a 400 on every account on Claude Opus 5.6, Claude Sonnet 5.6, Claude Fable 5.2 and Claude Mythos 5.2, and possibly on other models that run the same check.

Leave `tools[]` as first sent. On the Claude API, Claude Platform on AWS, Claude Models on Google Cloud (Anthropic managed) and Microsoft Foundry, the `inline-tools-2026-09-15` beta redefines a tool through a `tool_addition` block carrying a `tool_definition` (computer use and browser use excepted during the beta). Without that beta, introduce the new tool text in a new conversation.